**Why a sandboxed command cannot see certain credential folders**

On macOS, Linux, or WSL2 with Claude Code v2.1.341 or later, a sandboxed shell command that looks for a location such as `~/.azure` finds it hidden, with no configuration on your part. The same holds when the sandboxed command runs on a self-hosted runner. Certain sessions in Claude Desktop behave differently and keep those locations readable. The behavior comes from the default hidden-credentials list of Claude Code's Bash sandbox.